So that no directory appears under a second name in the sandbox, Anthropic Sandbox Runtime (srt) on Linux binds an `allowRead` or `allowWrite` path back over a denied directory only at its real location. Binding back has a limit when the deny is a pattern: the `allowRead` path returns on top of the tmpfs that masks the denied directory, but entries inside it that match the pattern remain individually masked. With a `denyRead` pattern ending in `/**`, all existing entries match, leaving readable only those created afterwards.